On the `FileUploadParams` builder in the Anthropic Java SDK, `expiresInSeconds` fixes the moment at which an upload to the Claude Files API expires. The value is a whole number of seconds counted from the upload, with a minimum of 3,600 (1 hour) and a maximum of 7,776,000 (90 days). Once the file is uploaded, the expiry can't be changed. Expiry is also not a guaranteed-deletion control, so read the File expiration part of Anthropic's Files documentation before relying on it for data handling.

```java
FileUploadParams params = FileUploadParams.builder()
    .file(Paths.get("/path/to/doc.pdf"))
    .expiresInSeconds(7776000L)  // 90 days, the maximum
    .build();
```